While her service warms up, Adaeze has it answer incoming POSTs with an error status, counting on the sender to come back later. When she registers the URL with an MCP server during warm-up, the registration fails on the spot and nothing is resent.

The request she turned away was the verification challenge of the MCP Events extension (SEP-3415, created 2026-10-05, status Final): a signed POST carrying a nonce that the endpoint echoes to show it wants webhook deliveries. The extension's guidance on retryable statuses for webhook event delivery does not apply to this challenge on a first subscribe. It is answered inside the `events/subscribe` call itself, and any non-`2xx` response fails that call with `CallbackEndpointError`.

Adaeze's endpoint needs to be ready before the client subscribes, so that it can verify the signature and reply with a `2xx` status and this body:

```json
{"challenge":"<nonce>"}
```